A developer of a gym class scheduler pastes Anthropic's sample markup into his login and payments pages. What appears on each is a small logo beside a plain text link, nothing like a button. The missing piece is the styling. The sample HTML for both buttons in Claude Platform OAuth (beta), the sign-in button and the Linked billing button, needs Anthropic's button CSS, which styles the `claude-button` class.

That CSS comes as a `<style>` block for the page's `<head>`. If the site's Content Security Policy doesn't allow inline styles, its rules go in the style sheet instead. This excerpt shows how it begins and is not the full block:

```html
<style>
  .claude-button {
    --claude-button-fill: #FFFFFF;
    --claude-button-fill-hover: #F5F4ED;
    --claude-button-text: #141413;
    --claude-button-border: #87867F;
    display: inline-flex;
    /* remaining rules */
  }
</style>
```

The same CSS serves both buttons.